**My Python script lists files for a Claude Managed Agents session, and my own input CSV shows up. I assumed a session-scoped list held only what the agent wrote. Is this a bug?**

No, that is expected. The beta call `client.beta.files.list(scope_id=session.id, ...)` returns the files you mounted into the session along with the agent's outputs. To separate them, check the `downloadable` field on each entry and skip the ones where it is false:

```python
files = client.beta.files.list(
    scope_id=session.id,
    betas=["managed-agents-2026-04-01"],
)
for f in files.data:
    if not f.downloadable:
        continue  # the list also holds the files you mounted
    file_content = client.beta.files.download(f.id)
```

With that check in the loop, the download step runs only for downloadable entries and passes over a mounted input such as your CSV.